**Comparison: the new VS Code dialogs and the agent map in Claude Code 2.1.269**

Version 2.1.269 of Claude Code, Anthropic's agentic coding tool, gave its VS Code extension three new surfaces. Two are dialogs for configuration and one is a map for watching sub-agents, the agents that a session starts to do parts of its work. Each surface has things that a user can change and things that stay read-only.

| Surface | What it shows | What a user can do | What is read-only |
|---|---|---|---|
| Hooks dialog | Hooks | Add, edit or remove hooks in user, project and local settings | Managed, plugin and session hooks |
| Permission rules dialog | Permission rules | Add or remove rules in user, project and local settings | Startup-option, session-only and managed rules |
| Agent map | The session's sub-agents, one card per agent | Use Stop agent | Agent transcripts |

Both dialogs write to the same three settings scopes, namely user, project and local, and both lock managed entries. They differ in two respects. The Hooks dialog offers three operations, including editing, while the Permission rules dialog is described as adding and removing rules. Their other locked categories also differ: plugin and session entries for hooks, startup-option and session-only entries for rules.

The Hooks dialog sits in the command menu. The agent map opens from a pill in the footer labeled "N agents". A related addition in the same release applies to the extension's Focus view, which began showing live progress rows for running subagents beneath the tool-call groups.